**Making Azure trust tokens from a GitHub repository**

To have Azure accept the tokens that GitHub issues to one repository, attach a federated identity credential to an Azure identity, either a registered Microsoft Entra application or a user-assigned managed identity. This is how Claude Code GitHub Actions signs in to Microsoft Foundry. The identity gets the `Foundry User` role on the Foundry resource. Its client ID, together with your tenant ID and subscription ID, goes into the repository secrets `AZURE_CLIENT_ID`, `AZURE_TENANT_ID`, and `AZURE_SUBSCRIPTION_ID`.